**Worked example: registering an Okta pipeline in the Claude Console**

Acme's pipeline authenticates as an Okta service app and needs the Claude API through Workload Identity Federation (WIF), in which an Okta JWT is exchanged for a short-lived Anthropic access token. The engineer has permission to create service accounts, federation issuers and federation rules in the Claude Console. Acme's Okta organization has API Access Management enabled, which custom authorization servers require, and the pipeline can call Okta's `/v1/token` endpoint and reach `api.anthropic.com`.

She opens the Workload identity page at `platform.claude.com/keys/workload-identity`, clicks **Connect workload** and picks **Custom OIDC**. The wizard registers the issuer, creates a service account and creates a federation rule. Sending the same values to the Admin API is the alternative.

The federation issuer names the custom authorization server and uses discovery mode:

```json
{
  "name": "okta-prod",
  "issuer_url": "https://acme.okta.com/oauth2/aus1a2b3c4d5e6f7g8h9",
  "jwks": { "type": "discovery" }
}
```

In discovery mode, Anthropic reads Okta's `.well-known/openid-configuration` document and fetches the JWKS, the set of signing keys, from the `jwks_uri` advertised there.

The federation rule links matching tokens to the service account:

```json
{
  "name": "okta-pipeline",
  "issuer_id": "fdis_...",
  "match": {
    "subject_prefix": "0oa1b2c3d4e5f6g7h8i9",
    "audience": "https://api.anthropic.com"
  },
  "target": { "type": "service_account", "service_account_id": "svac_..." },
  "workspace_id": "wrkspc_...",
  "oauth_scope": "workspace:developer",
  "token_lifetime_seconds": 600
}
```

Here `0oa1b2c3d4e5f6g7h8i9` is the Okta app's Client ID.